When an API is non-compliant, it can be standardized and fixed automatically, and documentation portals and API definitions can be created, managed and published. Both claims come from one listing in the Claude marketplace on claude.com, which words them as "Automatically standardize and fix non-compliant APIs, and create, manage, and publish documentation portals and API definitions." The product that the listing describes is Swagger.